An engineering manager at a video streaming startup, Yusuf, sees his team handle outages entirely in Slack. Alerts pile up, status updates come late, and notes get lost when one engineer's duty week ends and another's begins. He wants to know whether the AI agent in Slack has support for this work.

The claude-tag-oncall plugin, part of the GitHub repository anthropics/claude-tag-plugins, provides oncall support for @Claude in Slack. It covers five areas: alert triage, incident investigation, sitreps (situation reports), postmortems and rotation handoff. These match Yusuf's problems: triage for the pile of alerts, sitreps for the status updates and rotation handoff for the change of duty. His workspace adds the marketplace first and then installs claude-tag-oncall from it:

```bash
claude plugin marketplace add anthropics/claude-tag-plugins
```